**How do I print just Claude's text from Claude Agent SDK messages?**

New to this. My TypeScript loop over `query()` logs whole objects, and I only want the readable answer. Where is the string hiding?

**Answer:** The text sits inside `assistant` messages, which hold Claude's responses. Confirm the message type, then search `message.message.content` for a block whose `type` is `'text'` and read its `text` property:

```typescript
if (message.type === 'assistant' && message.message) {
  const textContent = message.message.content.find((c: any) => c.type === 'text');
  if (textContent && 'text' in textContent) {
    console.log(textContent.text);
  }
}
```

Place this inside your `for await` loop over the Claude Agent SDK's messages. The first check skips `system` and `result` messages, and the second skips responses without a text block.